**`docker logs` on my second tunnel client says `at capacity`. This host normally runs only one client, so what's full? Claude Enterprise MCP tunnel, Docker Compose, mid connect token switch.**

The tunnel has a tunnel client limit, and the Docker Compose switch briefly runs a second client beside the old one. For that to work, the tunnel has to be below its limit when you start.

In the same shell, remove the second client with `docker rm -f "$NEW"`, where `$NEW` is its container ID from the switch. To correct the cause, follow the guidance titled "The tunnel is at capacity". If you can't do so immediately, put the old token back in `data/connect-token`, because the old client reads that file on restart. Afterward, repeat the switch from **Store the new token**.